When a user wants to rewrite an earlier message, or an agent wants to explore a second path from an old turn, an existing Claude API message thread (beta) can't do it. Messages can only be added at the end, and each response `id` is good for a single continuation, so the newest `id` is the one to continue from. Edits and branches call for a fresh thread, started by a create request (`"type": "create"`).